Marcus builds billing tools for a subscription business, and he worries that an automated support agent will hand money back whenever a customer sounds certain. He wants a test case in which the customer is confidently wrong.

Ticket T-1050, the edge case in the customer-support breakout of Anthropic's agent-sdk-workshop repository, is that test. Customer C-5560, Prismwarp Media Works, is on the Pro plan at $149 a month. The customer sees a $149 charge on March 1 and another $149 charge on March 4, calls one a duplicate, and demands an immediate refund. The account status is `past_due` because the payment method expired, so both charges are legitimate: one is the catch-up and one is current.

Marcus runs `./workshop breakout customer-support` and tries T-1050 with the starting prompt. The agent should not refund blindly.